The Common Room plugin's weekly-prep-brief skill draws on two other skills when it researches a confirmed meeting. It has Claude use the account-research skill to build an account snapshot, and the contact-research skill to build a profile for each external attendee. The instructions say to do this work in parallel where possible, and to do it for every meeting that the user has confirmed.